After an unexpected change to a staging bucket, a site reliability engineer called Dmitri wants to know which coding session picked up cloud access, and through which configured credential.

The Compliance API answers this with `ccr_agent_proxy_anthropic_oidc_token_exchanged` activities from `GET /v1/compliance/activities`. Each one describes the Claude Code agent proxy exchanging an identity token for short-lived cloud credentials, and carries these identifiers:

- `credential_id`: the credential row, e.g. "apc_01HX..."
- `profile_id`: the agent proxy profile the credential belongs to, e.g. "capp_01HX..."
- `session_id`: the Claude Code session that triggered the exchange
- `target`: e.g. "aws" or "gcp"
- `agent_id`: the owning Claude Code agent, e.g. "cagt_01HX..."

Dmitri's lookup must accept both "cse_01HX..." and "session_01HX..." forms, since `session_id` uses whichever form the session's credential presented. An empty `agent_id` means that no agent owns the session.